**In Go, can I pass my prompt to Claude as a plain string?**

*My import also lacks a version suffix, so I may be behind.*

The Anthropic Go SDK's module path ends in `/v2`; fetch it with `go get github.com/anthropics/anthropic-sdk-go/v2`. In the basic request, the text is wrapped by `anthropic.NewTextBlock`, which is passed to `anthropic.NewUserMessage` and placed in `anthropic.MessageNewParams`. `client.Messages.New` takes a context plus those params and returns a message and an error. This program targets Claude Opus 5.6:

```go
package main

import (
	"context"
	"fmt"
	"log"

	"github.com/anthropics/anthropic-sdk-go/v2"
)

func main() {
	client := anthropic.NewClient()
	params := anthropic.MessageNewParams{
		Model:     anthropic.ModelClaudeOpus5_6,
		MaxTokens: 1024,
		Messages: []anthropic.MessageParam{
			anthropic.NewUserMessage(anthropic.NewTextBlock("What is a goroutine?")),
		},
	}
	message, err := client.Messages.New(context.TODO(), params)
	if err != nil {
		log.Fatal(err)
	}
	fmt.Println(message.Content)
}
```

Read the reply from `message.Content`.